The Message Batches API, according to Anthropic's October 8, 2024 announcement, unlocks large-scale data processing that had previously been less practical or cost-prohibitive. Anthropic illustrated the point with the analysis of entire corporate document repositories. Such a repository might involve millions of files, and the batching discount of 50% makes analyzing it more economically viable.